A sales operations lead in Dublin is told to get legal advice before signing a customer's data agreement, but he doesn't know any lawyers or where to look for one.

The dpa-review skill in Anthropic's claude-for-legal repository (privacy-legal plugin) includes a pointer in the message it shows non-lawyers before a Data Processing Agreement is signed. For anyone who needs a licensed attorney, solicitor, barrister or other authorised legal professional in their jurisdiction, it says the professional regulator's referral service is the fastest starting point. It names these bodies:

- US: the state bar.
- England & Wales: the SRA or Bar Standards Board.
- Scotland, Northern Ireland, Ireland, Canada and Australia: the Law Society.
- Elsewhere: the jurisdiction's equivalent.

For the lead in Dublin, that points to the Law Society.